**Briefing: the 1Password Developer Tools plugin for Claude**

1Password Developer Tools is a plugin in the Claude marketplace, listed at claude.com/marketplace/plugins/1password, where an "Add to Claude" button is offered. Its listing states the purpose in one sentence: "Keep secrets, API keys, and tokens out of committed .env files by importing and mounting them as 1Password Developer Environments."

A .env file is a file in which a software project keeps its environment variables, and a committed file is one that has been saved into the project's version control history. The plugin, by the listing's account, gives those values a different home. They are imported into 1Password Developer Environments and mounted from there, so they stay out of the committed file.

Two components are included:

- `1password` runs on the user's computer.
- `1password-environments` manages secrets in 1Password Developer Environments.

The description of `1password-environments` also says when that component is meant to be used. It names a user asking to import a .env file or to mount one, asking to list Environments or to create one, asking to view the secrets in an Environment or to add to them, and asking to store an API key or a token. Importing and mounting therefore appear twice in the listing, once as the method by which the plugin as a whole keeps secrets out of committed .env files and once among the requests that `1password-environments` is meant for.